Before a Zoom Video SDK Web app joins a session, it should already have resolved `sessionName`, `userName` and the role type. Its session token, a JWT, should come from the backend, and the SDK Key and Secret that make up the app's credentials belong on the server. These requirements are given by the Zoom plugin, a partner-built Claude plugin in Anthropic's knowledge-work-plugins repository, in the credentials step of its "Video SDK Web 5-Minute Preflight Runbook".